Following the analysis all the way from an articulated creative practice to documented decisions is one skill. Building a personal policy on AI use that matches one's own specific practice is a second, and checking that policy under the pressure of realistic situations is a third. Those three abilities are the stated goals of "Putting It All Together", a lesson in the AI Fluency for Creative Work course on Claude Academy.